**`claude import [source]` in Claude Code**

`claude import [source]` is a Claude Code CLI command that opens an interactive session and runs the `/import` command in it, bringing configuration from other coding agents into Claude Code. It takes the same `--dry-run` and `--yes` options as `/import`:

```
claude import codex --dry-run
```

The command needs Claude Code v2.1.213 or later. It isn't available on Amazon Bedrock, Google Cloud's Agent Platform, Microsoft Foundry, or Claude Platform on AWS, and turning off feature-flag fetching also makes it unavailable.